Paying a premium price bought up to 2.5x faster output from `claude-fable-5-2` (Claude Fable 5.2) and `claude-mythos-5-2` (Claude Mythos 5.2) starting November 9, 2026. The option applied to Messages API requests. Microsoft Foundry provided it through a separate deployment, and it was also present on the Claude API and on both the Anthropic managed and Google managed versions of Claude Models on Google Cloud. Anthropic calls this option fast mode.